The chat assistant of a home-brewing supply shop sometimes gets a declined answer from Claude, and the developer has a tangle of `if` statements that picks another model and resends the question.

Claude Platform's client-side refusal fallback middleware, in beta, replaces that code. Its fallback list is an ordered set of entries, each describing one retry. The option exists in all seven SDKs that ship the middleware (Python, TypeScript, C#, Go, Java, PHP and Ruby), and it has no default, so the developer has to supply it.

When a beta-namespace Create a Message response has `stop_reason: "refusal"`, in any category, the middleware works down the list from the top. The shop's preferred backup therefore goes first:

```json
[
  {"model": "claude-opus-5"},
  {"model": "claude-sonnet-5-5"}
]
```